**Does every Claude plan let me share a project with coworkers?**

*I keep hearing people talk about sharing Claude projects with their colleagues and making them visible to the whole company. Do I need a particular plan for that?*

Yes. The controls for project visibility and sharing in Claude are for users on Team or Enterprise plans. There is one more condition for the organization-wide option. A public project is one that everyone in your organization can view and use, and public projects can be disabled for an organization. Making a project public therefore depends on public projects being enabled for yours. Sharing a project with a group has a narrower requirement: it needs an Enterprise plan and is currently in beta.